**I've installed math-proof. How do I kick off a problem, and where does the output land?**

Anthropic's math-proof plugin for Claude Code is run from an empty working directory, with one directory per problem and one run at a time. Start Claude Code there and enter the skill command, followed by either the full problem or a file path:

```
claude --model claude-opus-5-5 --effort high
> /math-proof:solo <the complete problem statement, or the path of a file holding it>
```

The multi-agent skill is started the same way, with `/math-proof:siege` in place of `/math-proof:solo`. Output from `solo` goes under `./math-proof-solo/`, and output from `siege` goes under `./math-proof-run/`. When the run finishes, the session tells you where `proof.md` is.